Fabric orders, supplier prices and size charts all go into one agent session at a tailoring marketplace. The developer wants them sorted into folders with readable names and wonders whether a setup script must create those folders first.

No script is needed. In Claude Managed Agents (beta), each file resource (a file uploaded through the Files API and attached to a session) accepts an optional `mount_path`, which should be absolute when set. The path is rooted under `/mnt/session/uploads/`, and parent directories are created automatically.

```ts
{ type: "file", file_id: file.id, mount_path: "/suppliers/prices.csv" }
```

That entry lands at `/mnt/session/uploads/suppliers/prices.csv`. In the same way, `/data.csv` resolves to `/mnt/session/uploads/data.csv` and not to `/data.csv`. Leaving `mount_path` out is valid too, and the file then appears at `/mnt/session/uploads/<file_id>`, named by its ID.